**Which field belongs in the log column?**

A developer at a marina-management firm stores failed logouts in a table with a "reason" column. Filled from the error's type, it shows only a broad category.

For the Admin API member sign-out (`POST /v1/organizations/users/{user_id}/sign_out`, in beta for Claude Enterprise), the specific code sits in `error.details.error_code` of the standard Claude API error body. An attempt on the primary owner returns a 400 like this:

```json
{
  "type": "error",
  "error": {
    "type": "invalid_request_error",
    "message": "...",
    "details": {
      "error_code": "cannot_sign_out_primary_owner"
    }
  },
  "request_id": "req_018EeWyXxfu5pfWkrYcMdjWG"
}
```

Here `error.type` is `invalid_request_error`, while `error.details.error_code` holds `cannot_sign_out_primary_owner`, the value that identifies the cause. The developer fills "reason" from that nested field and adds columns for `error.message` and the top-level `request_id`. The outer `type` is `"error"`, which marks the body as an error response.